"Label Urgent Customer Support Emails", a one-click action in the email-agent demo (`anthropics/claude-agent-sdk-demos`), classifies emails with plain TypeScript and makes no AI call. An email is urgent if `from_address` includes a hard-coded VIP domain, or if its lowercased subject plus body contains a listed keyword as a substring.

```typescript
const vipDomains = ["@bigclient.com", "@enterprise.com", "@fortune500.com"];
const urgentKeywords = [
  "urgent", "asap", "critical", "emergency", "down",
  "not working", "broken", "immediately", "production issue",
  "security breach", "data loss"
];

const urgentEmails = emails.filter(email => {
  const isVIP = vipDomains.some(domain => email.from_address.includes(domain));
  const text = `${email.subject} ${email.body_text}`.toLowerCase();
  const hasUrgentKeyword = urgentKeywords.some(keyword => text.includes(keyword));
  return isVIP || hasUrgentKeyword;
});
```